**Default or opt-in: where Claude Code starts in auto mode**

Whether a new Claude Code session opens in auto mode depends on how Claude Code is accessed. Anthropic's Claude changelog announced that, starting August 14, auto mode is the mode in which new sessions run on three plans, while six other plans and platforms keep it opt-in, meaning that it has to be chosen rather than applying from the start.

| Plan or platform | Auto mode for new sessions from August 14 |
|---|---|
| Pro | Default |
| Max | Default |
| Team | Default |
| Claude Enterprise | Opt-in; admins can make it the default through managed settings |
| Claude API | Opt-in |
| Claude Platform on AWS | Opt-in |
| Amazon Bedrock | Opt-in |
| Google Cloud | Opt-in |
| Microsoft Foundry | Opt-in |

Team and Claude Enterprise fall on opposite sides of this line. New sessions on a Team plan run in auto mode from August 14 under Anthropic's change, alongside Pro and Max. Claude Enterprise is left out of that change, and auto mode remains opt-in there. For Enterprise, the announcement names a route that an organization can take itself: its admins can use managed settings to make auto mode the default.

The remaining opt-in entries are the Claude API, Claude Platform on AWS, Amazon Bedrock, Google Cloud, and Microsoft Foundry. Anthropic's word for all six opt-in cases is that auto mode "stays" opt-in, so the August 14 date does not alter their status.